**Different wording, same grade**

An answer can use another term, leave out a minor detail, or add code examples and still be marked correct, provided its core information matches the reference answer and nothing contradicts it. One generated answer gave a release date and the features but omitted the specific tab names, and it passed. Another wrote "Claude Console" for "Developer Console" and passed too. These lenient calls on phrasing came from Claude 3.5 Sonnet, the judge model in the recorded end-to-end evaluation of the Claude Cookbook guide "Retrieval augmented generation" from July 2024.